**Q: Our PagerDuty account is hosted in the EU service region. The Claude Tag form already filled in a host, so I figure I leave it alone, right?**

No, change it. The "Allowed websites" field of the Claude Tag PagerDuty connector is preset to `api.pagerduty.com`, but accounts on PagerDuty's EU service region use a different API host. Enter this value instead:

```text
api.eu.pagerduty.com
```

The rest of the setup is unchanged: put your PagerDuty API key in "Claude's API key", keep the PagerDuty plugin box selected if the form offers it, and click **Connect** to save the connector. Accounts outside the EU service region keep the preset.